Skill sharing in a Claude organization lets people share skills and plugins with specific colleagues without publishing them to the directory. It is separate from the Publishing setting, which governs whether people can publish to the directory. Items shared directly with a colleague don't appear in the directory and go straight to that colleague's skills list.